**Q: Can I paste the cURL samples as they are when I'm calling my self-hosted Claude Managed Agents server? I figured my environment variables would take care of routing.**

Edit them first. A cURL sample that contains `https://api.anthropic.com` sends the request to that address, so running it unchanged delivers your credential to Anthropic rather than to your own server.

Swap the host in each sample:

```text
https://api.anthropic.com  ->  $ANTHROPIC_BASE_URL
```

Make this replacement as part of pointing your client at the self-hosted server, before you run calls such as archiving or deleting a session.